**Q: When do hookify's hooks actually fire?**

The hookify plugin, from Anthropic's anthropics/claude-plugins-official repository, installs generic hooks on four events:

- **PreToolUse** runs before any tool executes, such as Bash, Edit or Write.
- **PostToolUse** runs after a tool executes.
- **Stop** runs when Claude wants to stop working.
- **UserPromptSubmit** runs when the user submits a prompt.

These hooks are generic in that your rules live outside them. The hooks read configuration files matching `.claude/hookify.*.local.md` and check whether any rule in those files matches the current operation. To change what hookify catches, you change those markdown rule files.